Why does "how many sets today?" get deliberation at all? A developer of a strength-training app expected Claude to answer such messages straight away and to save its reasoning for requests like a twelve-week plan around a race date. She runs Claude Mythos 5.2 at `high` effort with this setting:

```text
thinking: {type: "adaptive"}
```

Adaptive thinking lets Claude determine how much reasoning each request needs. With it on, Claude reasons more at higher effort levels and on more complex queries. It can answer an easier query directly, but how often it does so varies by model. Her combination sits at the far end: at `high` effort and above, Claude Mythos 5.2 and Claude Fable 5.2 think before almost every reply. What she observes follows from the model and the effort level, not only from how hard the question is.